**Q: Could someone show me a whole proxy config for a Claude Enterprise MCP tunnel on Docker Compose? I also can't tell what `local_tunnel_client` does to the file.**

Here is the reference `config/mcp-proxy.yaml` for the stack's proxy, `mcp-proxy`:

```yaml
listen_addr: ":8080"
log_level: info
shutdown_timeout: 30s
local_tunnel_client: true
tls:
  cert_file: /data/tls.crt
  key_file: /data/tls.key
routes:
  docs: http://docs-mcp.example.corp:8080
  search: http://10.0.12.7:9000
upstream:
  allowed_ips:
    - 10.0.0.0/8
```

With `local_tunnel_client: true`, the proxy refuses unknown keys in this file, so spell each key exactly. The `tls` block points to the proxy's server certificate and key. Replace `docs` and `search` with your own routes, which map names to internal server URLs, and narrow `upstream.allowed_ips` to the ranges covering those servers.